**`jsonl`: one list item per line**

`jsonl` is the `--format` value to use when a script parses list output from `ant`, the Claude API's CLI. Every item occupies a single line of JSON, so tools that work by line hand back complete items.

```bash
ant models list --format jsonl | head -n 3
```

The command above returns three lines, each a whole model object. List endpoints auto-paginate in `ant`, so the script does not request further pages itself.